# Design Note: Operating an Unattended Managed Agents Deployment

**Context.** A nightly report job runs as a scheduled deployment in Claude Managed Agents and is built with the Python SDK. A deployment starts sessions on a schedule, so no person or process is streaming their events.

**Creation.** The deployment is made once, during setup. After the agent and environment IDs exist, `deployments.create()` is called with `schedule`, `initial_events` and `async_tools`. Adding `deployments/<name>.md` to the `ant apply` command is the CLI equivalent. The runtime side contains no session loop.

**Version check.** Deployments arrived later than the rest of Managed Agents, so an installed SDK may lack `client.beta.deployments` and `client.beta.deployment_runs`, and an installed CLI may lack `ant beta:deployments`. Test before relying on them:

```python
hasattr(client.beta, "deployments")
```

`ant beta:deployments --help` checks the CLI. When support is absent, send raw HTTP to `POST /v1/deployments` with the `managed-agents-2026-04-01` beta header.

**Paused tool calls.** A tool-use event whose `evaluated_permission` is `ask` waits for confirmation with no time limit. The design therefore includes a handler for the `session.status_idled` webhook, whose URL is registered in Console. The handler lists the session's events and replies to every paused call with `user.tool_confirmation`, denying unless a rule has been given. Since that webhook might not come when async tools are in use, a timer also lists the events of `running` sessions. Each call gets exactly one answer.

**Testing and results.** `POST /v1/deployments/{id}/run` starts a run without waiting for the first firing. A fetch helper follows the latest `deployment_runs` entry to its `session_id`, which supplies both the Console link and `files.list(scope_id=session_id)` for artifacts.